# Why a token count doesn't shrink to the summary's size

A developer might send a compaction request body to the Claude API's token counter and expect a number that reflects the summarized conversation. The number that comes back covers the full `messages` array as submitted. The reason is that the beta `POST /v1/messages/count_tokens` endpoint allows the `compaction` field in the body but does nothing with it. Summarization is what that field triggers on `POST /v1/messages`.